A retry request for a refused Claude Message Batch item is a Python dict with two keys, `custom_id` and `params`. The first reuses the value from the refused result entry. The second describes the call to the new model.

```python
{
    "custom_id": entry.custom_id,
    "params": {
        "model": "claude-opus-4-8",
        "max_tokens": 1024,
        "messages": [{"role": "user", "content": prompts[entry.custom_id]}],
    },
}
```

In this Anthropic Python SDK example, `entry` is the refused result, `prompts` is the application's own dict of original prompts keyed by `custom_id`, and `claude-opus-4-8` is the model receiving the retry.